**Where a subagent's MCP credential goes**

A subagent that declares its own MCP server gets its credential from the session it runs in. In Claude Managed Agents (beta), credentials are supplied per session, not per agent, and they apply to all threads, including the ones opened when the lead agent delegates. A developer therefore gathers the MCP servers of the whole team, makes sure each has a vault credential, and passes the vaults through `vault_ids`. In Python the call is `client.beta.sessions.create(agent=lead_agent.id, environment_id=environment.id, vault_ids=[vault.id])`.